**Got `result: "failed"` on a Managed Agents outcome. That means the agent's work scored too low?**

It points at the rubric instead. In Claude Managed Agents (beta), a `span.outcome_evaluation_end` event with `result` set to `failed` means the rubric fundamentally doesn't match the task. One example is a `description` and a `rubric` in your `user.define_outcome` event that contradict each other, such as a description asking for an .xlsx file while the rubric demands a CSV. The session then goes `idle`.

Work that needs another pass is reported as `needs_revision`, which starts a new iteration. After `failed`, read the event's `explanation`, compare the description with the rubric, and fix the mismatch before defining the outcome again.